A founder forecasting costs for a help-desk agent wants one multiplier for what prompt caching will save on Claude Platform. No single number applies, because the saving depends on how many turns a task takes: shorter loops re-read less of their conversation.

Anthropic priced recorded runs with and without the cache discount, each model at its default effort. The average token cost per task without caching was:

| Workload | Model | Multiple of cached cost |
| --- | --- | --- |
| Claude Managed Agents task set (short sessions) | Claude Haiku 5.5 | 1.7 times |
| SWE-bench Pro | Claude Sonnet 5.5 | 3.1 times |
| SWE-bench Pro | Claude Opus 5.5 | 3.3 times |
| Small agent triaging bug reports | Claude Sonnet 5.5 | 7.3 times |

The founder should count the turns in a typical help-desk session and expect a smaller saving if sessions are brief. These results are directional, so the forecast should rest on the agent's own token counts.